Structured outputs, the Claude API feature that holds responses to a JSON schema, work together with the Batches API, streaming, token counting and extended thinking. Two features are incompatible with them: citations, where the request returns a 400 error, and message prefilling. Web search does work with structured outputs on Claude Opus 5.6 and Claude Sonnet 5.6, although the resulting JSON carries no citations.